Having dates in requests follow a member's local time instead of UTC depends on Claude knowing the time zone of that member's mailbox. None of the eight pre-selected permissions is the one meant for this, so an administrator has to add it under **Access** and approve it on the Entra app registration. The permission is `MailboxSettings.Read`, a read option of the Microsoft 365 connector for Claude Desktop in Claude for Government.